# How to bring up a Claude Code runner orchestrator

These steps set up on-demand runners for a Claude Code self-hosted environment, a public beta feature on Team and Enterprise plans. The orchestrator polls Anthropic for spawn requests and calls your hook to boot one runner per session.

1. **Install the hook.** Put an executable `spawn-runner` script in the hooks directory.

2. **Launch the orchestrator** with the environment secret and that directory:

   ```bash
   claude self-hosted-runner orchestrator \
     --environment-secret-file /etc/claude/environment-secret \
     --hooks-dir /etc/claude/hooks
   ```

3. **If you run a self-hosted Agent Proxy,** add `--agent-proxy-url https://<proxy-host>:8443`. Your hook then receives the address in `SELF_HOSTED_RUNNER_AGENT_PROXY_URL` and must set it on every runner it launches. For a new setup, apply the runner egress rule before the first runner starts.

4. **Hand over the work order.** The work order is a signed JWT that the new runner registers with instead of the environment secret. It arrives in a temp file named by `CLAUDE_RUNNER_WORK_ORDER_FILE`, and that file is removed when the hook exits. Copy the JWT itself into the workload, such as a Kubernetes Secret on the spawned Job, and keep its contents out of logs. The runner can read it from a file given to `--environment-secret-file`, or from `SELF_HOSTED_RUNNER_ENVIRONMENT_SECRET` set to the JWT value.

5. **Start each spawned runner with `--capacity 1`.** A work order bound to a session registers a single runner for that session. Larger values create slots that stay empty and trigger a warning at startup.

6. **Add replicas for availability.** The orchestrator is stateless between polls, so two or more copies can point at one environment, and each spawn request is claimed server-side by only one of them. Give all copies the same `--expected-spawn-seconds`.